When a Blazor app needs a DevExpress report viewer or the Report Designer added, configured or fixed, the Dx Reporting plugin for Claude has a skill aimed at that work. It applies to Interactive Server, WebAssembly and Auto apps, and the components it covers include `DxReportViewer`, `DxDocumentViewer` and `DxReportDesigner`. In the plugin's marketplace listing, this skill appears as `devexpress-reports-blazor`.